**Logging what kind of error a batched request hit, in Rust**

When one request in a Claude message batch fails, a log line is more useful if it names the kind of error next to the request's `custom_id`. With the Message Batches API in the Claude API Rust SDK, the failed line matches `MessageBatchResult::Errored(result)` and holds `result.error`. The kind comes from passing a reference to that error to `anthropic::ErrorEvent::from` and calling `.kind()`.

```rust
let id = line.custom_id;
if let MessageBatchResult::Errored(result) = line.result {
    eprintln!("[{id}] {:?}", anthropic::ErrorEvent::from(&result.error).kind());
}
```